**Do the `openai-` prefixed headers come back from Claude?**

*Our middleware charts latency from `openai-processing-ms`, records `openai-version`, and touches the authorization header directly. What breaks when the OpenAI SDK targets the Claude API?*

The two recorded values disappear. Claude's OpenAI SDK compatibility layer, which lets an official OpenAI SDK call Claude models, returns neither `openai-version` nor `openai-processing-ms`. Make the middleware tolerate their absence, and feed the latency chart from something other than that header. The `authorization` header is fully supported. Remember that the credential must be a Developer API key from the Claude Console in place of your OpenAI key.